**Tracking suggestions and filters in a document-review page**

An interactive review page has to keep its list of suggestions, the current filter and the active suggestion. Three properties cover this: `suggestions`, `activeFilter`, which begins as `"all"`, and `activeSuggestionId`, which begins as `null`.

```javascript
let state = {
  suggestions: [...],
  activeFilter: "all",
  activeSuggestionId: null
};
```

Each entry in the list has seven fields, namely `id`, `lineRef`, `targetText`, `suggestion`, `category`, `status` and `userComment`, with `status` being pending, approved or rejected. This data shape comes from the document-critique template in Anthropic's playground plugin.